Over a weekend, Joaquín built a small research assistant on Claude for his architecture studio. It works, but he wrote every helper by hand and his long sessions have become unwieldy. He wants to study the ways of giving an agent more reach before he writes more glue code.

Claude Academy's course Claude Platform 101 has a part named "Extending your agent" that suits this stage. Its four lessons are:

- "Built-in tools"
- "Skills"
- "MCP"
- "Context management"

This part is the third group in the course, placed after "Teaching your agent" and ahead of "Managed Agents". Joaquín can go to Claude Platform 101 in Claude Academy and look under "Extending your agent". Given his two complaints, "Built-in tools" and "Context management" are the titles closest to his situation.